**Is there a Claude plugin that lets me work with cloud infrastructure using SQL?**

Yes, the Claude marketplace lists a plugin called StackQL MCP Server. Its listing describes it as a "SQL-native query and provisioning engine for cloud infrastructure," so by that description the engine covers both querying cloud infrastructure and provisioning it, with SQL as its native language. The listing also says how the engine is made available: it is served over MCP via this command.

```
stackql mcp
```

That characterization of StackQL MCP Server as a query and provisioning engine is the wording of the plugin's own marketplace listing.